**Does going up to a 1M token context, or streaming tool inputs at fine granularity, knock a request out of zero data retention?**

Neither one does. On the Claude API, the 1M token context window and fine-grained tool streaming both run on `/v1/messages`, and both are eligible for zero data retention (ZDR) and for HIPAA readiness. The core Messages API has the same status. ZDR here means both forms: Legacy ZDR and Enterprise Frontier Safeguards (EFS ZDR), which is in beta.

Eligibility is decided feature by feature, so check anything else the request adds. Covered Models also require 30-day retention unless your organization qualifies to use them with ZDR. On Amazon Bedrock and Google-managed Claude Models on Google Cloud, the cloud provider is the data processor and its own controls apply.